To carry recent reasoning past a summary, a developer has to control the model on two occasions and hold two fields still. Summarization must run on a model with preserved thinking every time it happens after the reasoning was written, and later requests must go to a model able to read that reasoning. The `system` and `tools` fields have to match those of the summarizing request, apart from an unreferenced `defer_loading: true` tool. These are the conditions under which thinking in kept turns verifies after on-demand compaction, the Claude API beta `compact-2026-09-04`.